**Triple Whale's path to Claude-powered agents: a timeline**

Anthropic's Claude Platform case study of Triple Whale lists the company as small, based in North America, and working in ecommerce. Its AI agents run on Claude and help brands of every size automate complex analyses of customer acquisition, retention, conversion strategies and operations. The product developed in stages.

1. **The founding problem.** Triple Whale holds that brands have their data scattered across multiple platforms, which keeps them from understanding the entire business and from deciding with confidence. Anthony DelPizzo, Director of Product Marketing, said: "Our founders faced these challenges running a brand firsthand, and, since our origin, believed AI would be the unlock to solving them."

2. **The data platform.** The company began with a consolidated data platform that used proprietary pixel technology to capture comprehensive customer journey data. It later optimized that architecture for AI applications.

3. **MOI AI.** On this foundation Triple Whale developed MOI AI, where MOI stands for Metrics, Optimization, and Intelligence. MOI AI evolved into the company's suite of Claude-powered agents.

4. **Choosing a model.** Extensive testing led Triple Whale to make Claude 3.7 Sonnet its default agent model, because it kept context and accuracy on large, complex numerical datasets. Customers use those numbers to decide on marketing spend, inventory management and growth strategies.

5. **At the time of the case study.** Triple Whale was actively moving its systems from GPT-4 to Claude 3.7, including the main MOI chat that handles thousands of analytics questions each day.

6. **Plans.** The platform was first optimized for ecommerce and retail, and the company planned to reach broader industries. DelPizzo described the long-term vision as "powering more efficient growth for businesses in any vertical."